Priya maintains an invoice-processing agent, and it keeps ignoring the instructions she wrote for it. She can't tell whether they were picked up at all. In the Claude Agent SDK, those instruction packages are skills (`SKILL.md` files), and the SDK reports what loaded. Near the start of the stream it yields a system message with subtype `init`, whose `skills` array she can check before Claude starts working.

The array contains the user-invocable skills she defined with a `description` or `when_to_use` frontmatter field, along with the bundled skills included with Claude Code. It doesn't reflect her allowlist: the same skills appear whether or not she named them in the `skills` option of `query()`. Seeing a name there confirms that the skill loaded, not that her list lets Claude invoke it.